`attachment` is a field of the Claude API `ExternalKey` object, the external key config returned by `POST /v1/organizations/external_keys`. Its `type` is `"attached"` or `"unattached"`, telling whether any workspace uses the config to encrypt its data. Live and archived workspaces count, since an archived workspace's data remains encrypted under the config; deleted ones are excluded. The encryption path uses only an attached config, while an `unattached` config is inert and can be deleted.

```json
"attachment": { "type": "attached" }
```